If an MCP server's host gets blocked, or an environment or vault that a schedule relies on goes missing or is archived, a self-hosted Claude Managed Agents server stops starting sessions for that schedule. The error appears in the run history. Recovery takes two actions, both by the deployment's creator: correct the error, then resume the schedule. What the server has done in this situation is pause the scheduled deployment, so the second action is to unpause it.